# How to prepare a script that manages a Claude Tag Bundle

On December 22, 2026, the Claude Tag API gained endpoints for two parts of a Claude Tag Bundle: its service credentials, and its allowed or blocked domains. Work through these checks before writing the script.

1. **Confirm the organization type.** Both sets of endpoints were released in beta for Claude Enterprise organizations.

2. **Send the beta header.** Credential requests and domain requests alike require `experimental-claude-tag-2026-10-21`. Copy the value exactly; its date differs from the December release date.

3. **Pick the key.** An existing Enterprise Admin API key can make the changes if it carries the `write:claude_tag` scope. No newly issued key is called for when one with that scope already exists.

4. **List who holds that scope.** Since existing keys with `write:claude_tag` can alter a bundle's service credentials and can also edit which domains are allowed or blocked, any such key already in use has both abilities. Note where those keys live so that you know which jobs and people can make these changes.

5. **Decide where to watch for updates.** The endpoints are a beta of the Claude API, and Claude API changes are listed in the Claude Platform release notes, along with those for the client SDKs and the Claude Console, with the most recent at the top. Don't look for them in the `claude-code` repository's CHANGELOG.md, which covers Claude Code, or in the Claude Help Center's release notes, which cover Claude Apps.